A coworking chain emails its visitor-desk chatbot vendor: "We've already removed your app on our end. Please charge our other Claude organization instead." The vendor's script begins with an unlink call, and the developer wonders whether to run it.

With Linked billing (part of the Claude Platform OAuth beta, which can change and might not suit production), skip that step when the customer has already unlinked your app on their Linked platforms page. Send them to approve with the same user profile and scope, and have an Admin or Billing member approve for the other organization. Customer-billed requests stay refused until you exchange that approval's code.

Then overwrite the old `connection_id` with the new one, and store the new OAuth tokens if you use them. The profile reads **Linked** through the other organization. The first organization's spend cap for your app doesn't carry over.